**`claude respawn`**

The Claude Code CLI command `claude respawn <id>` restarts a background session, one of the parallel sessions monitored in agent view (`claude agents`). It works on a running session and on a stopped one. The `--all` form restarts running sessions, which is useful for picking up an updated Claude Code binary.

```
claude respawn 7c5dcf5d
claude respawn --all
```